Amara writes a Windows display tool for a book club's online meetings. When a comment disappears from the meeting's text panel, her tool should notice and say who or what removed it.

The Zoom Meeting SDK calls `onChatMsgDeleteNotification(const zchar_t* msgID, SDKChatMessageDeleteType deleteBy)` on the chat event listener when a chat message is deleted. `msgID` identifies the message and `deleteBy` gives the origin of the deletion. The Windows example in the Zoom plugin for Claude (anthropics/knowledge-work-plugins) handles three values: `SDKChatMessageDeleteType_By_Self` (deleted by the sender), `SDKChatMessageDeleteType_By_Host` (deleted by the host) and `SDKChatMessageDeleteType_By_DLP` (deleted by DLP policy). Its callback body reads:

```cpp
std::wcout << L"Message deleted: " << msgID << std::endl;
switch (deleteBy) {
    case SDKChatMessageDeleteType_By_Self:
        std::cout << "  (deleted by sender)" << std::endl;
        break;
    case SDKChatMessageDeleteType_By_Host:
        std::cout << "  (deleted by host)" << std::endl;
        break;
    case SDKChatMessageDeleteType_By_DLP:
        std::cout << "  (deleted by DLP policy)" << std::endl;
        break;
}
```